**Q: If I switch preserved thinking to the strict setting on Claude Fable 5.2, could a user see half an answer before the call blows up?**

No partial answer is produced. On the Claude Messages API, `prefix_mismatch_behavior: "error"` makes the API refuse a request with a 400 when a replayed `thinking` block fails the prefix check, which compares the `system` prompt, `tools` and earlier messages with those recorded in the block's `signature`. The refusal comes before the model produces any output.

```json
"thinking": {"type": "adaptive", "block_binding": {"prefix_mismatch_behavior": "error"}}
```

The field needs the beta header `thinking-binding-controls-2026-08-01`. The failure is also repeatable: sending the identical body again returns the identical 400, so the request has to change before it can succeed.